`workspace:read` is a classic Zoom OAuth scope described as "View workspace reservation information". The reference in the partner-built Zoom plugin for Claude associates seven APIs with it: List workspaces, Get a workspace's reservations, Get a workspace reservation by reservationId, Get a desk assignment, Get a location's hot desk usage, List workspace additional information with time range, and Get a workspace location floor map.